A short checklist covers what a new developer needs for a first request to Claude over the first-party API: an account, and a method of authentication. The account is a Claude Console account at `https://platform.claude.com/`. The authentication method can be, for example, a CLI sign-in on the developer's own computer or a Developer API key. With both items in hand, the developer's code can call the RESTful service hosted at `https://api.anthropic.com`, which is the Claude API.